**Two quick ones about `Anthropic::BetaRefusalFallbackMiddleware` in Ruby: is it attached per request, and which model name goes in it?**

It is attached once, at the moment you create the client, through the `middleware:` argument:

```ruby
middleware: [Anthropic::BetaRefusalFallbackMiddleware.new([{model: provider_model_id}])]
```

Here `provider_model_id` stands for the fallback model's ID as your provider spells it. The middleware needs that provider's own model ID, so check it before reusing a string from other code.

The middleware exists for providers without server-side refusal fallback support: the Anthropic Ruby SDK retries refused Claude requests itself. In that setup you omit the `fallbacks` parameter. What does go on each request is the conversation's `Anthropic::BetaFallbackState`, passed as `request_options: {fallback_state: state}` on `client.beta.messages` calls.